One bad delivery is enough to switch off a Claude Managed Agents webhook endpoint in two situations, unlike ordinary failures, which must continue for a sustained period. If the hostname points to a non-public IP when Anthropic connects, the endpoint goes off at once with the reason `auto-disabled: endpoint URL resolved to an invalid address`. If the server answers with a redirect, Anthropic does not follow it or retry, and that very first attempt sets `auto-disabled: endpoint URL returned a redirect (3xx)`. Either text appears in the endpoint's `disabled_reason`.